`SettingSource` is the TypeScript Agent SDK type that controls which filesystem-based configuration sources the SDK loads settings from. It has three values. `'user'` is global user settings at `~/.claude/settings.json`. `'project'` is shared, version-controlled project settings at `.claude/settings.json`. `'local'` is local project settings at `.claude/settings.local.json`, a file that is gitignored when Claude Code saves a setting to it.

```typescript
type SettingSource = "user" | "project" | "local";
```